# Before and after: editing an internal wiki entry on CMEK

A team drafted a wiki entry about customer-managed encryption keys (CMEK) on Claude Platform. With CMEK, a key in the team's key management service (KMS) wraps the data keys Anthropic uses to encrypt stored data. Four sentences needed revision.

**Draft:** "During setup we upload our key to Anthropic."
**Revision:** "Our key remains in our KMS, and Anthropic asks the KMS to wrap or unwrap data keys."
**Reason:** No upload takes place. The key never leaves the KMS, and Anthropic keeps no copy of it.

**Draft:** "Each Anthropic organization we run needs a key of its own."
**Revision:** "Our organizations may share one key, which then carries each organization's ID."
**Reason:** Sharing a key between organizations is possible on Claude Platform and Claude Enterprise, and the shared key carries the Anthropic organization ID of every organization that uses it.

**Draft:** "Send a test request to the new workspace, then attach the key."
**Revision:** "Attach the key to the new workspace before sending any request."
**Reason:** On Claude Platform and Claude Platform on AWS, a key attached ahead of a workspace's first request takes effect with that request. Anthropic recommends a new workspace for CMEK on that basis, and an early test request means the key is no longer attached before the first request.

**Draft:** "Ask around if you want to know about FIPS."
**Revision:** "Cryptographic standards such as FIPS are covered in the CMEK whitepaper in Anthropic's Trust Center, https://trust.anthropic.com/resources."
**Reason:** A wiki entry is more useful when it points to the document that answers the question.